# Briefing before a Claude Data rollout: cost and oversight

The Data template in Claude Artifacts builds dashboards, data stories, narrated short videos, and letters from a data warehouse or connected apps. An Owner on a Team or Enterprise plan who is preparing to offer it usually faces four questions from finance and operations.

**Is there a new allowance to buy?** No. Artifacts count toward each user's existing usage limits, the same ones used by the rest of Claude and by Claude Code.

**Which budget absorbs the usage?**

| Plan | Where usage goes | Admin controls |
|---|---|---|
| Team, seat-based Enterprise | Each user's seat usage limits, including session and weekly limits | Purchase usage credits for users who need more |
| Usage-based Enterprise | Organization consumption at standard API rates | Organization, group, and per-user spend limits apply |

**How do we find the dashboards people have shared?** Open Organization settings > Artifacts, go to Published artifacts, and set the Type filter to Data. Each shared Claude Data artifact appears with its owner and visibility.

**What does the Compliance API capture?** It logs the creation, viewing, editing, and deletion of Claude Data artifacts without including their content. More broadly, it records artifacts made in conversations and the Artifacts tab at the artifact level. Docs have their own limit: events for the doc are recorded, but comments, edits, and other activity within the doc aren't recorded yet.